**Worked example: outlining a runbook with the `documentation` skill**

Suppose an engineer needs a runbook, a step-by-step operational procedure, for restarting a background job queue. The engineer has Anthropic's Engineering plugin installed. Its `documentation` skill, found at engineering/skills/documentation/SKILL.md in the GitHub repository anthropics/knowledge-work-plugins, exists to write and maintain clear, maintainable technical documentation for different audiences and purposes, and the runbook is one of its document types.

The skill names five parts for a runbook. Applied to this case, they give the following outline:

1. **When to use this runbook.** This part describes the situation that calls for restarting the queue.
2. **Prerequisites and access needed.** This part lists what the operator must have before starting.
3. **Step-by-step procedure.** This part gives the restart actions in order.
4. **Rollback steps.** This part explains how to undo the procedure.
5. **Escalation path.** This part says where the problem goes next.

The draft can then be tested against the skill's principles. "Write for the reader" poses the question "Who is reading this and what do they need?" Here the reader is the person performing the restart. "Start with the most useful information" comes with the instruction "Don't bury the lede", so the most useful facts belong at the top instead of after background.

A further principle applies after the runbook is written. "Keep it current" rests on the skill's position that "Outdated docs are worse than no docs". If the restart procedure for the queue changes, the steps and the rollback steps in the runbook need to be updated to match.